A wealth projection in a client review prep document is presented as a hypothetical range simulated from forward assumptions, using the platform's nominal and real percentile bands, and must not be read as a forecast or plan result. It appears only when the advisor requests it, through a revision, as do three companion items: thematic or factor exposure, concentration and flagged issues, and peer or model comparison. The four share the "Further reads" block in the template for `/pre-meeting`, a skill in Anthropic's Claude for Financial Advisors plugin.